**Changing a repository's access level in a Claude Tag Bundle**

Access can't be flipped in either direction with a single list in the Claude Tag API, a beta for Claude Enterprise organizations only. Send the write list `repositories` (`Repositories` in C# and Go) along with `read_only_repositories` (`readOnlyRepositories` in Java and PHP, `ReadOnlyRepositories` in C# and Go). One list alone yields status `400` when an added entry conflicts with current access. Adding a write entry that covers a read-only repository gives `repository_read_only`, while adding a writable repository to the read-only list gives `repository_writable`.